`.anthropic-memory-store` is a marker file found in each memory store mount, the local folder where a session's memory store is downloaded (for example `/mnt/memory/user-preferences` in the docker-memory demo of anthropics/claude-quickstarts). The Python SDK uses this marker to decide whether to trust the folder. It is excluded from syncing, so it never moves between the folder and the server, and agents can ignore it.